While extending a backup service for a retailer's Claude Enterprise organization, a developer finds project IDs beginning with `chan_` among the familiar `claude_proj_` ones. Her input validator rejects them, and she starts searching for a separate set of URLs.

No separate set is needed for reading. Among the Compliance API's endpoints for chats, files and projects, every one that reads a project by ID accepts both forms: `claude_proj_` IDs for classic projects, which bundle chats, and `chan_` IDs for the new projects experience, in which a project is one ongoing conversation coordinated by Claude.

The service can therefore place either ID into the same path, such as `GET /v1/compliance/apps/projects/{project_id}/attachments`, using a Compliance Access Key with `read:compliance_user_data`. The validator should pass project IDs through as opaque strings.